**`config.packages` in the Create Environment response**

`config.packages` describes the package manager configuration of a cloud environment returned by the Claude API's beta Create Environment endpoint (`POST /v1/environments`). In the example response it has `"type": "packages"` and a key for each of six managers: `apt`, `cargo`, `gem`, `go`, `npm` and `pip`. The request named only pip packages, so the other five come back as empty arrays.

```json
{
  "apt": [],
  "cargo": [],
  "gem": [],
  "go": [],
  "npm": [],
  "pip": ["pandas", "numpy"],
  "type": "packages"
}
```